Noor, a junior developer at an events startup, has a recurring Zoom cleanup job deployed on several machines. She wants one machine to do it while the others skip their turn, and she wants the claim freed even when the job throws an error.

The Redis-style `withLock(lock, key, fn)` skeleton in the Zoom plugin's distributed meeting fallback reference (`anthropics/knowledge-work-plugins`) fits this:

```ts
export async function withLock(lock: { acquire: (k: string, ttlMs: number) => Promise<boolean>; release: (k: string) => Promise<void> }, key: string, fn: () => Promise<void>) {
  const got = await lock.acquire(key, 10_000);
  if (!got) return;
  try {
    await fn();
  } finally {
    await lock.release(key);
  }
}
```

It tries to acquire the key with a time to live (TTL) of 10,000 ms. A caller that does not obtain the lock returns without running `fn`; it neither waits nor throws. A caller that obtains it runs `fn`, and the `finally` block releases the key whether `fn` succeeds or fails. The reference's reconciliation scheduler calls it with the key `zoom:reconcile:leader`.